`commerce_common/streaming.py` in anthropics/commerce-agents lists the agent's stream events in its docstring. `to_sse` frames each event, and a host ignores any type it does not know. A `ui` event carries one enriched component, and `ui_partial` carries the same component while its call is still streaming. `cart_update` holds the whole cart after a cart write. `change_update` holds a change record after it moved.